**Authentication additions to the C# Vertex package**

A C# team looking for auth profiles, interactive OAuth or Workload Identity Federation in the Anthropic C# SDK's Vertex AI package needs a release dated 2026-05-05 or later. On that date these three capabilities were added to the client together, and the version that carried them was Anthropic.Vertex 0.4.0.